Message queuing in Claude Managed Agents lets a client send events to a session whether its status is `running` or `idle`. The session processes them in the order they were sent. A client therefore has no need to wait for a response before submitting its next message. Two states are exceptions and take only settle events: a session waiting on the client (`stop_reason: requires_action`) and a session paused at its budget (`budget_reached`).